**From test customer to real customers**

Real customers can't link a Linked billing app (beta, Claude API) while it isn't live, since linking is open only to the people on the app's **Test users** list. Try the flow first with a second Claude organization of yours acting as the customer: link it, bill a request, and check the result in the Claude Console. When that test works, open the app to your customers by publishing it.